Every minute or so, Oskar reruns the same notebook cell to see if Claude has finished summarizing his podcast network's episode notes. He wants his script to wait by itself and continue when the bulk job completes.

For a job submitted through the Message Batches API, which processes Messages requests asynchronously, the answer is polling: asking for the status repeatedly with a pause between checks. The Claude Cookbook's batch processing tutorial (October 8, 2024) does this in Python with a `while True` loop like this one.

```python
import time
import anthropic

client = anthropic.Anthropic()

def monitor_batch(batch_id, polling_interval=5):
    while True:
        batch_update = client.beta.messages.batches.retrieve(batch_id)
        if batch_update.processing_status == "ended":
            return batch_update
        time.sleep(polling_interval)
```

Each pass retrieves the batch. The function returns it when `processing_status == "ended"` and otherwise sleeps for `polling_interval`, which defaults to 5 seconds. Oskar can pass a different interval as the second argument.